Escalations bound for compliance review can be packaged by an agent that also assembles entity files and reviews source documents. Anthropic's template for these three tasks is KYC screener, where KYC refers to the checks a compliance team runs when onboarding a new client. It is counted among the five finance and operations templates in Anthropic's set of ten pre-built finance agent reference architectures for Claude.